**On the Anthropic-managed Claude offering in Google Cloud, I can read usage analytics but I'm unsure about cost. Isn't it one permission for both?**

It's one permission per endpoint. On Claude Models on Google Cloud (Anthropic managed), the beta Usage and Cost Analytics API requires `usageAnalytics.list` for `/v1/organizations/analytics/usage` and `costAnalytics.list` for `/v1/organizations/analytics/cost`. Being able to read token counts doesn't show that you hold the cost permission.

Send both calls to the platform's organization-level base URL with Google Cloud credentials, since Admin API keys don't work there. `roles/claude.admin` is the only predefined role that grants these permissions. This platform has no legacy cost report to fall back on.